Code w/ Claude, Anthropic's annual developer conference, had two further stops planned after its San Francisco 2026 edition. In a recap dated May 12, 2026, Anthropic said it would take the event to London on May 20-21 and to Tokyo on June 5-6. The company added that all Day 1 keynotes and breakout sessions would be streamed live.